Running TikTok Ads skills live in Claude, as opposed to feeding them exports from TikTok Ads Manager, calls for a connection to an outside host. In the Claude marketplace plugin TikTok Ads Skills by PaidSync.ai, that host is mcp.paidsync.ai, and the bundled connector that reaches it is listed under the name Paidsync.